Before choosing a model, the builder of a hiking trail advisor wants to know where her 2,500-token guide will be reused between requests instead of billed in full each time.

Prompt caching on the Claude API works only when the prompt reaches the model's minimum cacheable length. Above the lowest tier of 512 tokens, the minimums are:

| Minimum | Models |
| --- | --- |
| 1,024 tokens | Claude Opus 4.8, Claude Opus 4.1, Claude Sonnet 5, Claude Sonnet 4.6 |
| 2,048 tokens | Claude Opus 4.7, Claude Mythos Preview |
| 4,096 tokens | Claude Haiku 4.5, Claude Opus 4.6, Claude Opus 4.5 |

Her guide clears the first two rows but misses 4,096, the highest minimum, so Claude Haiku 4.5 would process it uncached and return no error. On Anthropic-operated platforms such as the Claude API, Claude Opus 4.1 is retired and Claude Opus 4.5 is deprecated.